**Forgot to activate? Fix it and send the attach again**

A bucket that was never activated can't be attached to a workspace in Enterprise Frontier Safeguards (EFS, beta), and neither can an `external_storage_id` that names no External Storage in your organization. The Admin API reports both as `storage_not_attachable` in `error.details.error_code`; other reasons in the `message` go to your Anthropic account team. A workspace and bucket need the same user profile, or none on both, otherwise you get `storage_profile_mismatch`. Both failures leave everything unchanged unless the `message` lists saved changes. Activation in Python:

```python
import anthropic

client = anthropic.Anthropic()

storage = client.beta.organization.external_storage.activate(
    "estrg_01SDCCSbTxrXDpWc1phhtcfK"
)

print(f"status: {storage.status.type}")
```